**Design note: a high-volume agent service on Claude Opus 5.6**

**Context.** Our service calls the Messages API on the Claude API and currently runs Claude Opus 4.5. It carries heavy traffic, accepts images, and combines server tools with client tools. This note records the design decisions for adopting Claude Opus 5.6.

**Decisions that any starting model would require**

*Traffic.* The load moves to Claude Opus 5.6 gradually, because it is heavy and runs on the Claude API.

*Refusals.* The service treats a refusal as a planned case, and a fallback is configured as part of the migration.

*Tool loop.* Using server tools and client tools together puts the loop on the list of things to check, so it gets its own review.

*System messages after tool results.* When an operator makes a decision mid-run, we pass it to the model in a system message that follows the tool results. That message gains an introductory line on Claude Opus 5.6. Handoff notes sent in the same position get one too.

**Decisions that follow from starting on Claude Opus 4.5**

These two also apply to services leaving Claude Opus 4.6 or Claude Opus 4.1.

*Status display.* The forced status messages that we use today are retired in favor of progress updates.

*Images.* Cost figures and coordinate handling for requests with images were established on Claude Opus 4.5. Both are rechecked on Claude Opus 5.6 instead of being carried over.